**Q: I'd rather start with read-only connectors for claude-tag-oncall. I believe that's enough for the investigation side?**

It is. The claude-tag-oncall README states that even read-only access covers the whole investigating side. It also says that agent connectors, which are credentials a workspace admin configures for Claude itself to hold, let Claude investigate and resolve issues on its own. For that reason the plugin includes a small reminder in its output: when an investigation had to lean on pastes and exports from people, the final report ends with one line recommending an agent connector for the tools that were missing.